# Which File to Open: A Decision Guide for computer-use-best-practices

This guide maps common questions to files in `computer-use-best-practices`, the macOS-only computer-use reference implementation in Anthropic's `anthropics/claude-quickstarts` repository. The project is for instructional purposes only and belongs in a disposable macOS VM.

**If the question is about macOS permissions,** read `computer_use/preflight.py`. It checks for the Screen Recording and Accessibility permissions.

**When screenshot dimensions or encoding are the concern,** the place is `computer_use/image.py`, home of `target_image_size`, the JPEG encoding step and a sanity check on size.

**For how old screenshots leave the conversation,** see `computer_use/formatters.py`. Its pruning is cache-aware and comes in two strategies. The interval strategy, the default, keeps the request prefix identical for many turns so prompt caching keeps hitting. The simple strategy shows the cache-hostile behaviour for comparison.

**To follow desktop actions,** open `computer_use/tools/computer.py`, which controls the screen with pyautogui and covers zoom and key aliasing.

**Web actions** are handled in `computer_use/tools/browser.py`, where Playwright drives a headless Chromium browser.

**Several actions chained in one turn** point to `computer_use/tools/batch.py`, which implements the `computer_batch` and `browser_batch` tools.

**If terminal output needs changing,** edit `computer_use/render.py`. Turn headers, deltas, usage and banners are all printed through it.

**For what a run saves,** look at `computer_use/trajectory.py`, which is responsible for the on-disk transcript, its images and the per-run scratch directory.